**Q: Tunnel page in claude.ai says "Beta token". Meaning? I was about to replace it.**

That label marks a research preview MCP tunnel. In Claude Enterprise, three signs on a tunnel's page identify one, and any of them is enough: a **Beta** badge, the words **Beta token**, or a missing **Connect tokens** section. The page is the one that an Owner opens from **Organization settings > Tunnels**.

Hold off on the replacement and first read the guidance on upgrading from research preview. The routine steps have an Owner create the new connect token (the credential that the tunnel client reads at startup) under **Connect tokens**, a section that a research preview page may not have. One case is handled differently: if the token leaked, follow the leaked-credential response, even on a research preview tunnel.